**Moving a paused turn between a batch and `/v1/messages`**

*A request paused inside my Claude Message Batch and I don't want to wait for another batch. Tokens are portable, so I can finish it on `/v1/messages`, can't I?*

Don't count on it. With Resumable Messages (beta, header `resumption-2026-10-08`), resume a turn on the same endpoint where it paused. Moving it between a Message Batch and `/v1/messages`, in either direction, might fail with the error `resumption_token_unusable`. For your case, create a new batch and send the token there.

One restriction is absolute: a turn that sets `fallbacks` or `speed` can't move to a batch at all. In the C# and Go SDKs those fields are `Fallbacks` and `Speed`.